**Q: I've done some SEO before, and my understanding is that a title should put the service first and the business name last, and stay around 60 characters. Is that what the seo-ai-visibility skill recommends too?**

That matches it. The content rewrite guide of the seo-ai-visibility skill, in Anthropic's small-business plugin, says a page title should be under about 60 characters, be unique, say what the page is, and lead with the thing being searched for. Its example contrasts a title that opens with "Home" and ends in a slogan with one that puts the service and location ahead of the business name:

```
Bad:   Home | Okonkwo Mechanical | Your Trusted HVAC Partner Since 2009
Good:  Commercial HVAC Service in Bergen County NJ | Okonkwo Mechanical
```